**Q: We turned on Claude Code Security and I'd like a trail of when scanning was switched on and when scans ran. Which events do I pull?**

Call the Compliance API endpoint `GET /v1/compliance/activities` and pass four values in its `activity_types[]` filter. `claude_code_security_center_config_updated` shows Claude Code Security Center scanning being enabled or disabled for an organization. `claude_code_security_scan_created` marks the start of a scan. `claude_code_security_scan_cancelled` appears when in-flight scans for a project are cancelled. `claude_code_security_scan_run_updated` concerns one individual run, and it is logged when that run is archived, unarchived, or resumed after a billing pause.

```
GET /v1/compliance/activities?activity_types[]=claude_code_security_scan_created&activity_types[]=claude_code_security_scan_cancelled
```

The `activity_types[]` filter cannot be combined with `exclude_activity_types[]` in the same request.